**Q: Why is `efs` null on every row when I list Claude API user profiles?**

Lists never report that program. The `programs.efs` field gives a profile's standing in Enterprise Frontier Safeguards, and a list of user profiles shows it as `null` for every profile, whatever the real standing. Retrieve the individual profile to read it. It can still be `null` there: the field has a value only when the platform's attestation for the program is in place on the profile, or when the entity that the profile represents has applied to the program. The parent `programs` field is present when the request sends no user-profiles beta header, and it is absent under `user-profiles-2026-09-04` and earlier beta headers.